**Our admin tool enforces unique Skill labels of 64 characters or fewer because the Claude Skills API demands it. Still true?**

Only for requests that send the `skills-2025-10-02` beta header. Under that header the label field is `display_title`, limited to 64 characters and unique per workspace.

Without the header, which the Skills API no longer requires, the label is called `display_name` and the rules are looser. It can be up to 255 characters long and it isn't unique, so two Agent Skills may share one. You may also omit it, in which case it is derived from the `name` in the Skill's `SKILL.md` file. If your tool looks Skills up by label, account for possible duplicates after migrating.